# Timeline: External Storage on one workspace, from attach to archive

This sequence follows a workspace managed as `anthropic_beta_workspace` with the Anthropic Terraform provider (public beta). It assumes `efs-2026-10-01` is in `betas` and that Anthropic has enabled the organization for External Storage.

**Stage 1: attach.** The configuration sets one member of `inference_data_privacy`, the block that governs where retained inference data and transcript copies go:

```terraform
safeguards_storage = { external = { external_storage_id = "estrg_..." } }
```

`transcripts_storage` accepts the same form, and each of the two can be set without the other. The attach is not immediate. It takes effect some time after the apply.

**Stage 2: the member is deleted from the configuration.** Nothing is detached. Terraform manages only the members that are set, so removing one member, or the entire block, leaves the workspace with the values it has and produces no planned change.

**Stage 3: detach.** Detaching has to be written explicitly, by setting the member to `{ internal = {} }`. With zero data retention, `safeguards_storage` is set to `{ none = {} }` instead. Like the attach, the detach takes effect some time after the apply.

**Stage 4: protection is lifted.** `deletion_protection` defaults to `true`, and with that value Terraform refuses to destroy or replace the workspace. The operator sets it to `false` and applies that change first.

**Stage 5: destroy.** Terraform can now destroy the resource, which archives the workspace. Replacing the resource would archive it too.